**I pasted our SPIRE keys into the Anthropic federation issuer once. That's a one-time setup, isn't it?**

It isn't. SPIRE rotates its JWT signing keys frequently, by default on the CA's schedule (`ca_ttl`, 24 hours). When a Claude API Workload Identity Federation issuer is registered with an inline JSON Web Key Set (JWKS) instead of a discovery URL, you must update that JWKS at every rotation.

Each update has two timing rules. Add the new key before workloads begin presenting tokens signed with it. Remove a superseded key once the tokens signed with it have expired.

Removal matters as much as addition, because a stale key left in an inline JWKS stays trusted indefinitely.